The paid channels table in the Channel Selection Guide, found in the campaign-plan skill of Anthropic's marketing plugin, lists five options. Search ads (SEM, search engine marketing) are best for high-intent lead capture, at medium effort. Social ads are best for awareness, retargeting and lead generation, at medium effort. Display/programmatic is best for awareness and retargeting, at low-medium effort. Sponsored content is best for thought leadership and lead generation, at medium effort. Events/sponsorships are best for relationship building and brand, at high effort.